Claude Code builds a single API request each time the user presses enter. It assembles the user's message together with the system prompt, the tool definitions, the user's CLAUDE.md file, the conversation history and any files in context. All of this is sent to the API as one request, as Lydia Hallie describes in her July 7, 2026 article on claude.com about choosing a model and effort level.